Not every resource on a Claude Managed Agents session carries an ID, because memory store entries come without one. Ruby code that walks a session's resources and reads each ID needs a guard on the entry's type, skipping when `entry.type == :memory_store`. The entries themselves are found under `.data` on the object that the Ruby SDK returns from `client.beta.sessions.resources.list`, called with the session ID.

```ruby
client.beta.sessions.resources.list(session.id).data.each do |entry|
  next if entry.type == :memory_store
  puts "#{entry.id} #{entry.type}"
end
```